Formula cells that come back as `None` in `pandas`, in `load_workbook(data_only=True)` or in most previewers point to a file that has not yet been recalculated. Those tools read cached values, the stored results of formulas, and openpyxl saves each formula only as a string without one. Anthropic's xlsx skill, in the anthropics/skills repository, therefore treats recalculation as a required step for any workbook containing formulas.